Settings for the built-in toolset of Claude Managed Agents (beta header `managed-agents-2026-04-01`) come at two levels: a baseline for the tools as a group, and adjustments for particular tools. An agent might have tools enabled in general while `web_search` alone is disabled. Within the `agent_toolset_20260401` entry of the agent's `tools` array, the baseline belongs in the `default_config` object. Per-tool adjustments, such as `{ "name": "web_search", "enabled": false }`, belong in the `configs` array.